**A refused setup request can still leave the channel set up**

A refusal from the Claude API's beta Set Up Slack Channel endpoint does not always mean nothing happened. Claude Tag first sets the Slack channel up and then applies the values sent with it, the same way Update Slack Channel would. When those values are refused, the channel exists with all settings unset, and its identifier can be read from the error's `details.slack_channel_id`. The values in question (`enabled`, `environment_id`, `guest_policy`, `instructions`, `model`, `reply_mode`) travel in the optional `settings` object.

```json
{
  "slack": {"channel_id": "C0456EFGH", "workspace_id": "T0123ABCD"},
  "settings": {"guest_policy": {"type": "restrict"}}
}
```